An IT administrator prepares Claude Code for a university computer lab with limited bandwidth. She sets `CLAUDE_CODE_DISABLE_NONESSENTIAL_TRAFFIC` to `1` to turn off auto-updates, telemetry and similar traffic, and is surprised that the official plugin marketplace still gets registered on a fresh machine.

The official plugin marketplace auto-install isn't covered by that variable. Claude Code has a separate one for it, `CLAUDE_CODE_DISABLE_OFFICIAL_MARKETPLACE_AUTOINSTALL`, so she sets both in `settings.json`:

```json
{
  "env": {
    "CLAUDE_CODE_DISABLE_NONESSENTIAL_TRAFFIC": "1",
    "CLAUDE_CODE_DISABLE_OFFICIAL_MARKETPLACE_AUTOINSTALL": "1"
  }
}
```

A second item also sits outside the reach of `CLAUDE_CODE_DISABLE_NONESSENTIAL_TRAFFIC`. It doesn't affect gateway model discovery, which has its own opt-in, so the lab's choice about that feature is made separately.